The Embat plugin for Claude accepts questions written in plain language, according to its Claude marketplace listing. Seven areas are named as open to these queries: cash, debt, treasury forecasts, accounting, PSP reconciliations, payments, and intercompany positions. The listing says the replies are "answered with your real numbers from Embat," meaning the figures come from the user's own data held there.